The `smb-onboard` skill in Anthropic's Small Business plugin has a rule for return sessions with an older profile. If the `## Business context` block exists but has no Country, Currency or Financial year end line, as with profiles written before those fields existed, Claude reads the values from the accounting ledger if one is connected and otherwise asks the one locale question about country and invoicing currency. Only those three fields are updated, and the owner is not re-interviewed.